**The natural-language querying skill in Claude's MongoDB (Self-Managed MCP) plugin writes update and delete commands from plain English too, correct?**

No, its description does not include those. The Claude marketplace listing says the `mongodb-natural-language-querying` skill generates read-only MongoDB queries (find) or aggregation pipelines using natural language. The queries it is described as producing are read-only ones. To build them, the skill draws on two kinds of context: the collection's schema and sample documents. It is one of seven skills in the MongoDB (Self-Managed MCP) plugin, which connects to a MongoDB deployment through a self-managed MongoDB MCP Server using your connection string.